**Google Cloud has two Claude offerings with nearly the same name. For threshold compaction, is the difference cosmetic?**

It is a real difference in API support. Claude Models on Google Cloud (Anthropic managed) lists threshold compaction for both the Messages API and Managed Agents, each in beta. Claude Models on Google Cloud (Google managed) lists the Messages API alone, also in beta. Microsoft Foundry follows the Google-managed pattern: the variant hosted on Anthropic and the variant hosted on Azure both list only the Messages API, in beta.

The distinction affects setup. This feature summarizes older context automatically, and on the Messages API you opt in with a `compact_20260112` edit and the `compact-2026-01-12` beta header. In Managed Agents, compaction is always on.